# Worked example: pricing a Claude Sonnet 5.6 workload

Suppose a data analysis job sends Claude Sonnet 5.6 a total of 20 million input tokens and gets back 3 million output tokens. Prices are quoted per MTok, meaning per million tokens.

**Base cost.** Claude Sonnet 5.6 charges $2 / MTok for input and $10 / MTok for output.

- Input: 20 × $2 = $40
- Output: 3 × $10 = $30
- Total: $70

**Through the Batch API.** Batch requests are discounted 50%, and the discount covers input and output alike. The same job then comes to $20 plus $15, or $35.

**With prompt caching, outside the Batch API.** Caching on Claude Sonnet 5.6 has three prices: a 5-minute cache write is $2.50 / MTok, a 1-hour cache write is $4 / MTok, and a cache read is $0.10 / MTok. Assume that the 20 million input tokens divide into 1 million billed as 5-minute writes, 15 million as reads, and 4 million as ordinary input.

- Writes: 1 × $2.50 = $2.50
- Reads: 15 × $0.10 = $1.50
- Ordinary input: 4 × $2 = $8
- Input total: $12, and $42 once the $30 of output is added

**Reusing the method on another model.** The $0.10 read price equals 5% of the base input price of Claude Sonnet 5.6, and that percentage depends on the model. Claude Opus 5.6, Claude Opus 5.5, and Claude Sonnet 5.5 also use 5%. Claude Fable 5.2, Claude Mythos 5.2, Claude Fable 5.1, and Claude Mythos 5.1 use 2.5%. The remaining models use 10%.